**Briefing: the Make plugin in the Claude marketplace**

Make is a plugin with a listing in the Claude marketplace, at claude.com/marketplace/plugins/make. Its purpose, as the listing describes it, is to take recurring work that a user spots in Claude and turn it into two kinds of things: Make automations and AI Agents. Both keep running in the cloud.

*Where a user works with it.* The listing names three places: Claude Chat, Cowork, and Claude Code. From these, a user can build automations and AI Agents, run them, and manage them. The automations and agents are connected to the apps and data they need.

*What the user can see afterward.* According to the listing, "Everything stays visible in Make's visual landscape, so you can inspect and change it anytime." An automation or agent that was built from a Claude product therefore also appears on the Make side, where the user can look it over and alter it.

*How the parts relate.* The listing's description involves three locations. Claude is where the recurring work is noticed and where building, running, and managing can be done. The cloud is where the resulting automations and AI Agents keep running. Make's visual landscape is where all of it remains visible for inspection and changes.